An infrastructure engineer would rather not store a long-lived API key in a repository just so CI can review submitted plugins. He asks whether the job can prove its identity some other way.

The `scan-plugins` action in anthropics/claude-plugins-community supports Workload Identity Federation (WIF). When its `anthropic-federation-rule-id` input is set to a WIF rule ID of the form `fdrl_...`, the action mints a GitHub OIDC token and exchanges it for a short-lived access token, so no static key is needed.

Three more things are then required. The calling job needs `permissions: id-token: write`, and the inputs `anthropic-organization-id` (the org UUID) and `anthropic-service-account-id` (`svac_...`) must both be set.

```yaml
    permissions:
      contents: read
      id-token: write
```

```yaml
        with:
          anthropic-federation-rule-id: fdrl_...
          anthropic-organization-id: <org-uuid>
          anthropic-service-account-id: svac_...
```

He leaves `anthropic-api-key` unset, since only one auth method should be configured.